A maintainer reviewing AI-written pull requests keeps seeing changes that turn every test green yet don't belong in the project. She asks whether anyone measures models on code quality beyond passing tests.

Cognition, which builds the autonomous AI software engineer Devin, made a benchmark for this purpose, called Frontier Code. A benchmark here is a standard set of tasks used to grade models. Cognition built its own because existing benchmarks kept rewarding code that passed tests but wouldn't survive a real codebase. Silas Alberti, Cognition's SVP of Research, calls Frontier Code an "anti-slop" standard.

Frontier Code is one of a series of benchmarks that Cognition uses to evaluate frontier models. The company pairs scores with hands-on use: its highest-taste developers put each new model through a real day of work and judge whether they would keep the code.